**Sharing Claude Code customizations with teammates**

A developer who has tuned Claude Code for a project often wants colleagues to get the same setup without repeating the work. The Claude Code team's advice is to put the configuration under version control: check the `settings.json` file into git. Teammates then gain the improvements that one person made, such as a marketplace reference for internal plugins or a list of extra folders under `"additionalDirectories"`.